# A first `thinking` parameter leaves behavior as it was

The `thinking` parameter can be introduced into requests that never had it, purely to deliver `"drop_block"`, the option that drops thinking blocks invalidated by a change to earlier content:

```json
{"thinking": {"type": "adaptive", "block_binding": {"prefix_mismatch_behavior": "drop_block"}}}
```

Nothing else changes, because Claude models with preserved thinking, such as `claude-fable-5-1`, think adaptively by default. The request also needs the header `anthropic-beta: thinking-binding-controls-2026-08-01`.